**A `429` frees the stored tokens, and one error value doesn't**

Rate-limited with `429` on the first try at refreshing a Linked billing customer's token? Nothing was revoked. Anthropic's Python sample for Claude Platform OAuth (beta) saves the original tokens, which clears the hold, and reports the error, leaving you to wait and resend. A `503` refusal (one with `retry-after` and top-level `"type": "error"`) and other `4xx` responses also clear the hold. The exception is a body with `"error": "invalid_grant"`: the hold stays, `hold_reason` becomes `"invalid_grant"`, and `RefreshOnHoldError` is raised.

```python
if response.status_code != 200:
    # A refusal that keeps the refresh token, so take the hold off.
    save_tokens(connection_id, tokens)
    response.raise_for_status()
```